**Design note: startup sequence for an iOS 27 assistant app**

*Context.* The app uses Claude for Foundation Models, the beta Swift package that exposes Claude as a server-side model in Apple's Foundation Models framework. Requests are made on behalf of individual users.

*Credential.* We adopt `.appAttest(clientID:)`, the package's recommended mode. App Attest lets every install demonstrate that it is an unmodified, genuine copy, and usage is billed to our workspace. We ship no key, and the credential itself needs no backend. Development and production builds both use it, with the constraint that they run on a physical device.

*Attribution.* Our backend makes one profile for each user through `/v1/user_profiles`, keeps the profile ID alongside the user record, and delivers it to the app. The package then puts the ID in the `anthropic-user-profile-id` header of every request and adds the `user-profiles-2026-08-18` beta. An ID that the API doesn't recognize fails the request. Should we move to `.proxied` auth, in which our own relay adds the credential, that relay must forward both headers.

*Launch.*

```swift
let model = ClaudeLanguageModel(
  name: .opus5_5,
  auth: .appAttest(clientID: "clid_..."),
  userProfileID: profileID
)
try await model.authenticateIfNeeded()
```

Attesting with Apple costs a few seconds, once per install, and would otherwise land on the first prompt. We rejected `session.prewarm()` for this job: it begins attestation too, but it never reports errors. `authenticateIfNeeded()` throws on failures such as an unsupported device or unregistered client ID, which lets us react.

*Steady state.* Subsequent requests draw on a short-lived token held in the Keychain. Refreshing an expired one requires a Secure Enclave signature on the device and a single short round trip (two following a relaunch), with no new attestation. The credentials stay on their device; they are neither synced nor backed up.